**Worked Example: From Allocation Drift to Suggestions in client-review**

This example follows the client-review skill in the meeting-prep-agent plugin of Anthropic's anthropics/financial-services repository. The client and figures are hypothetical.

An advisor asks Claude to prepare for a meeting. In the Client Context step, Claude collects the client's name and household members, account types (here a taxable account and an IRA, though the skill also lists Roth, 401(k) and trust accounts), total assets under management (AUM), and the last meeting date with open action items. It records the life stage as pre-retirement, one of four alongside accumulation, retirement and legacy. It also obtains the Investment Policy Statement (IPS), the document holding the target allocation, risk tolerance and constraints.

The Allocation Review step sets current weights against those targets, with columns for Target, Current, Drift and Action. Its seven rows are US Large Cap, US Mid/Small, International Developed, Emerging Markets, Fixed Income, Alternatives and Cash. The skill tells Claude to flag drift that exceeds the IPS rebalancing threshold, which it describes as typically 3-5%.

Suppose this IPS sets the threshold at 5%. US Large Cap has a 40% target and stands at 46%, so Claude flags it. Cash has a 5% target and stands at 6%, so it goes unflagged.

In the Proactive Recommendations step, the flagged drift permits a suggestion of rebalancing trades, which the skill ties to drift exceeding thresholds. Claude also considers tax-loss harvesting, cash deployment or withdrawal planning, Roth conversion opportunities if applicable, beneficiary updates or estate planning needs, and an insurance review covering life, disability and long-term care (LTC). The repository's README says its agents do not execute transactions and that outputs are staged for human sign-off.